**My tool does a slow HTTP request. When I abort the beta tool runner in the Anthropic TypeScript SDK, how does the tool find out?**

The signal that you gave to `anthropic.beta.messages.toolRunner()` arrives on the second argument of the tool's `run` method, as `context.signal`. There are two useful things to do with it:

```ts
betaZodTool({
  name: 'long_task',
  inputSchema: z.object({ query: z.string() }),
  description: 'A long-running task',
  run: async (input, context) => {
    context?.signal?.throwIfAborted();
    const result = await fetch(url, { signal: context?.signal });
    return result.text();
  },
});
```

The first line covers early cancellation: `throwIfAborted()` throws an `AbortError` if the run was already cancelled before `run()` was called. The second line covers mid-flight cancellation: handing the signal to a downstream operation such as `fetch` lets that operation be cancelled while it is in progress.